**Incident write-up: a closed Safety Case with half an audit trail**

*An illustrative scenario on Claude Models on Google Cloud (Anthropic managed).*

**What happened.** An engineer holding `roles/claude.admin` listed cases in the Safety Cases API, opened one, read a flagged message, and sent a response. A colleague later found the case closed and searched the audit logs. Only the response appeared.

**The calls and their permissions.**

```
GET  /v1/compliance/review/cases                complianceReviewCases.list
GET  /v1/compliance/review/cases/{id}           complianceReviewCases.get
GET  /v1/compliance/review/items/{id}           complianceReviewItems.get
POST /v1/compliance/review/cases/{id}/respond   complianceReviewCases.update
```

**Why every call was authorized.** Admin is the only predefined role with the compliance permissions, which also include `complianceReviewNotices.list` for `GET /v1/compliance/review/notices`. They apply to every workspace in the organization, so the engineer could read the flagged prompt and response through `complianceReviewItems.get` whichever workspace they came from.

**Why the case was closed.** Responding to a Safety Case closes it. The `respond` call was the cause.

**Why three calls were missing.** Google Cloud writes the `respond` route to Admin Activity audit logs. The compliance read routes go to Data Access logs, which are off by default, and this team had never turned them on.

**A mistaken assumption.** The colleague expected the reads in Admin Activity because encryption key routes under `/v1/organizations/external_keys` show up there. Those routes are an exception. For most routes on the platform, the audit log type is Data Access.

**Follow-up.** The team turned on Data Access logs and added a note to its checklist that a response closes the case.